A Console organization's usage-tier spend cap started coming back as a read-only spend limit on 2026-10-15, when the Anthropic TypeScript SDK reached version 0.135.0. Messages received a pair of additions in the same release. One was a new parameter named `speed`, and the other was a field of the same name under `usage`, written `usage.speed`.